Halfway through a refactor, Jun notices that Claude Code is editing the wrong module. He wants to halt it, undo the detour and make Claude propose changes before touching anything else.

Three keyboard shortcuts cover those steps. Ctrl+C stops Claude mid-task. Pressing Esc twice opens the rewind menu, where Jun picks an earlier point in the conversation to roll back to, including the file changes Claude made along the way. Shift+Tab cycles the permission modes, which set how much Claude may do without asking. The three most used are `default`, `acceptEdits` and `plan`.

Jun presses Ctrl+C, taps Esc twice to return to the point before the wrong turn, then hits Shift+Tab until he sees "plan". In plan mode Claude proposes and he approves before anything changes.